Pulling the wrong client's data into a prep doc is a privacy incident, according to the `/pre-meeting` skill of Anthropic's Claude for Financial Advisors plugin, and common names make it easy to do by returning coincidental matches. A name match is therefore never enough. Claude is told to show multiple CRM candidates by name, masked email and account and ask the advisor to choose. Even a candidate with an exact email match or the most recent activity only becomes the default choice and still needs confirmation. For Salesforce, Redtail, Wealthbox or another CRM, the skill calls this its disambiguation rule.